An engineer at a parcel-locker company has just created her Claude agent and its environment through Terraform. The apply finished, and she wants a quick check that what exists matches her files. She had planned to compare each setting by eye.

A second plan does this. After an apply with the Anthropic Terraform provider, which is in beta and manages Claude Platform resources as code, run the command once more:

```bash
terraform plan
```

The expected report is `No changes`. If the plan proposes changes that she didn't make, that is a bug to report. The place for the report is the issues page of the provider's GitHub repository, `anthropics/terraform-provider-anthropic`, at https://github.com/anthropics/terraform-provider-anthropic/issues. Changes that come from her own edits after the apply are a different case, since only changes she didn't make call for a report.